Moving an admin token out of an `ant` CLI profile and into the shell environment takes one line. After signing in to a Claude Console organization under a profile called `admin` with the `org:admin` scope, run this:

```bash
export ANTHROPIC_AUTH_TOKEN=$(ant auth print-credentials \
  --profile admin --access-token)
```

The shell stores whatever the inner command outputs, which is the profile's short-lived access token. Repeating the line replaces an expired token with a fresh one. The piece of the Claude Platform CLI that produces the value is `ant auth print-credentials`, given the profile name and the `--access-token` flag.